**Q: Hi! Claude Code is stuck before my session starts and says it `couldn't verify your sign-in with Anthropic yet`. I definitely logged in last week. Do I have to log in all over again?**

Try waiting first. This cause and `still loading` both appear when your organization's settings have to load before a session can start and Claude Code hasn't been able to load them. For either one, let the dialog retry, or run your command again if Claude Code exited.

Signing in again is the step to take if the sign-in message keeps coming back. In that case, run this in your shell:

```
claude auth login
```